An IT administrator asks Claude Code to remove a build folder whose location sits in a shell variable he set long before the conversation. The delete is stopped even though he knows the path is harmless.

In auto mode, Claude Code's permission mode where a classifier model reviews actions for you, the classifier blocks a recursive forced delete whose target is a shell variable not assigned in the conversation it sees, or a glob rooted at such a variable:

```
rm -rf "$VAR"
Remove-Item -Recurse -Force $dir
```

Without the assignment, it can't tell what would be deleted. The block clears when he names the exact path, or when Claude re-runs the delete with the resolved literal path written into the command. Deletes whose target the classifier can resolve aren't affected. One form is handled differently: a glob directly under the variable, as in `rm -rf "$VAR"/*`, is a critical path.